**Q: Before calling Delete Skill Version on the Claude API, I want to check skill IDs with a regex and store them in a fixed-width column. What pattern should I use?**

Avoid locking in a pattern or a length. In the Claude API's Delete Skill Version endpoint, `DELETE /v1/skills/{skill_id}/versions/{version}`, the `skill_id` path parameter is a string that uniquely identifies the skill, and both the format and the length of these IDs may change over time. A regex or column width based on the IDs you see today could reject valid IDs later. Keep `skill_id` as a plain string of variable length and place it in the path exactly as you received it.